A newly promoted team lead at an office furniture dealer keeps asking two questions on Monday mornings: which promised callbacks are late, and which are still coming up. He also needs to look up the people on his team. His company works in Badger Maps, a field sales platform, and he checks what it offers for Claude.

Badger Maps (Standard), listed in the Claude marketplace, has two follow-up tools:

- `list_future_followups`
- `list_overdue_followups`

The names split follow-ups into future and overdue, the same division as his two questions. The listing also has two user tools:

- `find_user`
- `get_user_profile`

These four are the two smallest groups among the 21 tools that Badger Maps (Standard) names for Claude. The remaining 17 concern accounts, routes and check-ins.